**Q: I'm new to the TypeScript Agent SDK. I assumed the conversation ID only arrives in one special message at the end, so I've been waiting for that. Is that right?**

No, you don't need to wait for a particular message. The session ID, which is the value you store to resume a conversation later, is in the `session_id` field of any message you receive. Read it inside your `for await` loop:

```typescript
import { query } from "@anthropic-ai/claude-agent-sdk";

const initialQuery = query({
  prompt: "Remember this number: 42",
  options: { model: "claude-opus-4-7" }
});

let sessionId: string | undefined;
for await (const msg of initialQuery) {
  sessionId = msg.session_id;
}
```

The line `sessionId = msg.session_id` works the same way over `session.stream()` in the V2 session API. That API is only available through Agent SDK 0.2.x, since 0.3.142 removed it.